With an API key in `$ANTHROPIC_API_KEY` and the target environment's ID in `$ENVIRONMENT_ID`, one shell command removes that environment from the Claude API:

```bash
curl https://api.anthropic.com/v1/environments/$ENVIRONMENT_ID -X DELETE \
    -H 'anthropic-version: 2026-10-21' \
    -H 'anthropic-beta: managed-agents-2026-04-01' \
    -H "Authorization: Bearer $ANTHROPIC_API_KEY"
```

The key travels as a bearer token, alongside the version header and the Managed Agents beta header. The operation being invoked is the beta Delete Environment endpoint.